# Comparison: three ways of handling mix

"Mix" refers to the proportions in which products or segments contribute to a total. The `variance-analysis` skill in Anthropic's finance plugin (repository anthropics/knowledge-work-plugins) treats it in three different ways.

**1. Mix as a residual.** In the basic price/volume method, Total Variance = Actual - Budget (or Prior). The mix effect has no formula of its own: it is the leftover interaction term, or it is allocated proportionally. When mix is embedded in the price and volume terms, those two effects alone sum to the total variance.

**2. Mix as a separate term.** The three-way decomposition gives each effect its own calculation:

```
Volume Effect = (Actual Volume - Budget Volume) x Budget Price x Budget Mix
Price Effect  = (Actual Price - Budget Price) x Budget Volume x Actual Mix
Mix Effect    = Budget Price x Budget Volume x (Actual Mix - Budget Mix)
```

**3. Mix across segments.** Rate/mix decomposition is for blended rates across segments with different unit economics. It sums over each segment i:

```
Rate Effect = Sum of (Actual Volume_i x (Actual Rate_i - Budget Rate_i))
Mix Effect  = Sum of (Budget Rate_i x (Actual Volume_i - Expected Volume_i at Budget Mix))
```

The skill illustrates the third method with gross margin. Product A earns a 60% margin and Product B 40%. A budget mix of 50% A and 50% B blends to 50%, while an actual mix of 40% A and 60% B blends to 48%. The mix effect explains those 2 percentage points of margin compression.

| Method | How mix appears |
|---|---|
| Price/volume | Residual, or allocated proportionally |
| Three-way | Budget price and volume times the change in mix |
| Rate/mix | Budget rates times each segment's departure from expected volume at budget mix |